**Why a subagent's output comes back marked as partial (Claude Agent SDK)**

On Claude Code v2.1.246 or later, an agent that uses up its allowed number of agentic turns stops, and its output is returned with a partial marking. You can resume the agent so that it continues its work. The turn limit behind this behavior is set with `maxTurns`, an optional numeric field of the agent's `AgentDefinition`, written in camelCase in Python as well.

```python
from claude_agent_sdk import AgentDefinition

agent = AgentDefinition(
    description="Explores the codebase.",
    prompt="You research code and summarize findings.",
    maxTurns=20,
)
```